**`headersHelper` and plugin auto-update in Claude Code**

A `headersHelper` command declared in a plugin's marketplace entry takes that plugin out of Claude Code's auto-update. Auto-update is the background pass that, in an interactive session, refreshes each marketplace with auto-update on and updates the plugins installed from it. The pass skips any plugin whose entry has a `headersHelper` command, including when the marketplace itself has auto-update turned on.